**Tool reference: Badger Maps (Standard) for Claude**

The Claude marketplace listing for Badger Maps (Standard), a field sales platform, names 21 tools. Grouped by what their names refer to, they cover five areas: accounts, routes, check-ins, follow-ups and users.

**Accounts (10 tools).** Nearly half of the set concerns accounts:

- `create_account`
- `delete_account`
- `get_account`
- `get_account_brief`
- `get_account_by_external_id`
- `get_accounts_in_area`
- `list_accounts`
- `search_accounts`
- `update_account`
- `update_account_address`

**Routes (4 tools).** The route group consists of `create_route`, `get_route`, `list_routes` and `update_route`.

**Check-ins (3 tools).** For check-ins, the listing names `create_checkin`, `get_checkins` and `update_checkin`.

**Follow-ups (2 tools).** Both follow-up tools are listing tools, one named for upcoming items and one for late ones: `list_future_followups` and `list_overdue_followups`.

**Users (2 tools).** The remaining pair is `find_user` and `get_user_profile`.

The groups add up as 10 + 4 + 3 + 2 + 2 = 21.

Reading the names by their leading verb shows some patterns. Accounts, routes and check-ins each have a `create_` tool and at least one `update_` tool, while follow-ups and users have neither. Only one tool in the set begins with `delete_`, and it is `delete_account`; no tool is named for deleting a route or a check-in. Seven names start with `get_`, which makes it the most common prefix, followed by `list_` and `update_` with four each.